**Three quantities behind every Claude model choice**

Capabilities, speed, and cost are the three things a developer weighs when selecting a Claude model. The current lineup shows how speed and cost vary:

| Model | Input / output per MTok | Comparative latency |
| :-- | :-- | :-- |
| Claude Fable 5.2 | $8 / $40 | Moderate |
| Claude Opus 5.6 | $4 / $20 | Moderate |
| Claude Sonnet 5.6 | $2 / $10 | Fast |
| Claude Haiku 5.5 | From $0.10 / $0.50 | Fastest |

MTok means one million tokens, and these are base prices. The latency labels are relative to the lineup, and real latency depends on prompt length, output length, and thinking effort. How to balance the three factors is the subject of the guide at https://platform.claude.com/docs/en/about-claude/models/choosing-a-model.

A table serves a person reading it. A program has another route, the Models API, which lets code query a model's limits and capabilities. An application that offers several Claude models can look up what Claude Opus 5.6 supports through this API instead of keeping hand-copied figures. The list endpoint is documented at https://platform.claude.com/docs/en/api/models/list.

Once the decision is made, it has to be written into code as an identifier. Claude Opus 5.6 is `claude-opus-5-6` on the Claude API, Microsoft Foundry, and Claude Platform on AWS, among other platforms, while Amazon Bedrock (bedrock-runtime) uses `global.anthropic.claude-opus-5-6`. Before storing such a string in configuration, a developer should understand model IDs, aliases, and pinned snapshots, whose workings are set out at https://platform.claude.com/docs/en/about-claude/models/model-ids-and-versions.